On Team and Enterprise plans, the built-in browser in Claude Cowork and the Claude in Chrome extension are under the control of the organization's owner, who decides whether each is available. A member who doesn't see the built-in browser in Claude Desktop should contact their admin. The same step applies when the "Preferred browser" setting, located under Settings > Cowork, is missing one of its options.